**Response of Create a Dream (`POST /v1/dreams`, Claude API beta)**

Create a Dream returns HTTP 200 on success, with a JSON dream object in the body. The object describes an asynchronous job that reads a memory store and past sessions and writes a reorganized version of the store. Its fields are `id`, `archived_at`, `created_at`, `ended_at`, `error`, `inputs`, `instructions`, `model`, `output_behavior`, `outputs`, `session_id`, `status`, `type`, and `usage`. The `type` field is `"dream"`. The Dreams API is in research preview, so this shape may change without the usual deprecation period.